Under fallback credit, a Claude Platform beta for retrying refused requests on another model, a developer can send back the partial response that preceded the refusal. That partial response gets no discount and is billed as normal input. Continuing from it is still the recommended way to control spend whenever it is possible, for two reasons: the fallback model writes only the rest of the answer, and server tools that have finished are not billed again.